**`max_wait_seconds`: range and type**

`max_wait_seconds` states the longest that one wait can last when Claude calls the wait tool (`wait_20261101`) for an async tool result in the Claude API. The field can be omitted. When given, it is an integer count of seconds, with `1` as the lowest value and `86400` as the highest. The API passes the number to Claude and does not enforce it, which leaves applying the limit to the application.

```json
{ "type": "wait_20261101", "name": "wait", "max_wait_seconds": 300 }
```